After a late edit, Samir gets two tickets. The expense plugin has vanished from Claude Desktop on 3P, and the deployment plugin that should be mandatory is merely optional. His marketplace entry, which uses per-plugin levels (Claude Desktop 20.3155.0 or later), reads:

```json
"installationPreference": "by_plugin",
"plugins": {
  "expense-policy": "auto_instal",
  "deploy-gaurd": "required",
  "*": "available"
}
```

The two typos have different effects. When Claude Desktop can't read a level, as with the misspelled `"auto_instal"`, it hides the plugin. When the plugin's name is misspelled, the level has no effect and the real plugin gets the level of `"*"`, which covers every plugin not named. That is why `deploy-guard` became `"available"`.

Samir corrects the level to `"auto_install"` and the name to `deploy-guard`. To find such names, he clicks **Validate** in the entry in the in-app configuration window. Names must match `marketplace.json`, including letter case.